`CMA_STORE__POOL_MAX_CONNS` and its file key `store.pool_max_conns` set an upper bound on the database connections opened by one server's pool in self-hosted Claude Managed Agents. The default is `24` and the minimum is `4`. The value is an integer written as plain digits, with no sign, leading zero, or underscore, and the setting applies only with `store.backend: postgres`.

```yaml
store:
  backend: postgres
  pool_max_conns: 12
```